Asked what she does, Priya says "we clean things," although her company serves both homes and offices in two towns. She wants help that reflects the real business, and her website describes it better than she does off the cuff.

The smb-onboard skill, which handles onboarding in Anthropic's Small Business plugin, tells Claude to extract three basics from an owner's site, each with a use. What the business actually sells goes into the business context, where it is sharper than a one-line owner description alone. Who it sells to, whether consumers, businesses, both or a specific niche, feeds every skill that drafts customer-facing copy. The service area or locations feed the local-service and retail skills. For Priya, that means her listed services, her mix of home and office clients, and her two towns.